**I thought `enabled` on a connector was its own on/off switch, separate from the tool policies. Why do they seem to move together?**

They are tied by definition. In a `BetaConnector` object, which the Claude API's beta Connectors API returns for a remote MCP server an organization has added, `enabled` is false exactly when `tool_policies` has a `*` entry of `blocked`. The rule runs in both directions. If `enabled` is false, you will find a `*` entry of `blocked` in `tool_policies`; if no such entry exists, `enabled` is true. You can check both fields with `GET /v1/organizations/connectors/{connector_id}`, which is available to Claude Enterprise organizations only and requires the header `anthropic-beta: ce-connectors-2026-09-16`.